Every voice memo saved in a note-taking app gets a short title from Claude. The job is simple, and the developer kept it cheap on Claude Haiku 4.5 by allowing only a small reasoning allowance. On Claude Haiku 5.5 she can't find where that number goes.

Claude Haiku 5.5 has a different control. Effort, set in `output_config.effort` of a Messages API request, decides how much the model thinks, taking over from Claude Haiku 4.5's `budget_tokens`:

```json
{
  "thinking": { "type": "adaptive" },
  "output_config": { "effort": "medium" }
}
```

This fragment shows the field at `medium`. For work that ran on Claude Haiku 4.5 with no thinking, or on a small budget to save tokens, a lower effort level is the right pick. At a lower level Claude Haiku 5.5 thinks less, and on simpler requests it can skip thinking entirely, which suits memo titles.